"Agents and workflows" is the last topic section before the final assessment in the Claude Academy course "Claude with Google Cloud's Vertex AI". It begins with a lesson of the same name and then covers parallelization workflows, chaining workflows and routing workflows. The later lessons are Agents and tools, Environment inspection and Workflows vs agents, and a quiz on agents and workflows closes it.